**Our team is fussy about how commit messages read. If I use Anthropic's Commit Commands Plugin, should I keep writing them myself, and can I push whatever Claude writes without looking?**

The plugin's README recommends letting Claude draft the messages, and its reason is that the commit message analysis learns from your repository's style. One of the steps in the `/commit` slash command is examining recent commit messages in order to match that style. Pushing without looking is a different matter. The README's tip is "Always review the commit message and changes before pushing". Its best practices for `/commit` say much the same: trust the automated message, but verify that it's accurate. Claude does the drafting, and you check both the message and the changes before anything goes to the remote.